What happens to a Claude Managed Agents deployment when its agent goes away depends on how the agent was removed. Archiving the agent archives the deployment. Deleting the agent delays archival until the next scheduled run, and a deployment that has no schedule gets no automatic archival at all. The beta webhook for deployment archival, which also covers archiving a deployment directly, is `deployment.archived`.